Raw HTTP calls to Claude Managed Agents, Anthropic's beta harness for running Claude as an autonomous agent, need this header on each request to one of its endpoints:

```
anthropic-beta: managed-agents-2026-04-01
```

The header name is `anthropic-beta`, and the value identifies the Managed Agents beta. One override applies. When the documentation page for the particular feature you are calling gives other header instructions, those instructions take priority and you send what that page says.